A participant developed headaches soon after starting the study drug, and they faded when it was stopped. Nothing else in his history explains them well, but the site physician never restarted the drug. The physician asks whether a fairly strong causal rating is still open to her.

It is, under the five-category example scale in the NIH/FDA protocol template of the clinical-trial-protocol skill (Anthropic's anthropics/healthcare repository). **Probably Related** applies when evidence suggests a causal relationship and the influence of other factors is unlikely. The event, including an abnormal laboratory test result, occurs within a reasonable time after administration, is unlikely to be attributed to concurrent disease or other drugs or chemicals, and follows a clinically reasonable response on withdrawal (dechallenge). The example adds that "Rechallenge information is not required to fulfill this definition," so the missing restart does not block the rating.